`deal-screening`, a skill in Anthropic's anthropics/financial-services repository, is intended for three situations: reviewing new deal flow, triaging inbound materials, and deciding whether to take a first call. Its description lists five trigger phrases: "screen this deal", "review this CIM", "should we look at this", "triage this teaser" and "deal screening". CIM stands for confidential information memorandum, one of the inbound documents the skill handles along with teasers and broker materials.